A staff engineer, Lucinda, has been asked to review a pull request adding a dozen Claude Code shortcuts, and she has no checklist to judge them by.

The command-development skill in Anthropic's plugin-dev toolkit summarizes seven best practices for slash commands, and she can apply them to each file:

1. Single responsibility: one command has one clear purpose.
2. Clear descriptions make the command discoverable in `/help`.
3. Arguments are always documented with the `argument-hint` frontmatter field.
4. Tools stay minimal, using the most restrictive `allowed-tools`.
5. Thorough testing verifies that all features work.
6. Comments explain complex logic.
7. Error handling considers missing arguments or files.

A command in the pull request that both deploys and writes documentation falls short of the first practice. One that uses `$1` with no `argument-hint` falls short of the third.